For autonomous projects that run over multiple days, and for expert-level work in frontier research, the model that Anthropic lists on the Claude Platform is Claude Fable 5.1. Anthropic positions it as next generation intelligence for agents that run a long time. A million output tokens cost $50 and a million input tokens cost $10. With a 5-minute time to live, writing to the prompt cache on this model costs $12.50 per million tokens, and reading from it costs $0.25 per million tokens.